After a refusal, a `billing_error`, the tool use limit, the compaction limit, or another `exhausted` error from a model request, a message to the primary thread leaves scripts open, and at the budget it gets a 400 error. A single stop in Claude Managed Agents (beta) with async tools makes that message end scripts: any other `session.error` event with `retry_status` type `exhausted` that comes from outside a model request. The message must arrive before the thread goes idle, scripts waiting only on you are spared, and errors at a thread's restart follow different rules.